After copying a working cURL command from a teammate and editing the URL to another region, a developer on a bike-share support tool gets a signature rejection. The message gives no hint about which part is wrong.

On Claude Platform on AWS, cURL signs requests using AWS SigV4 through the `--aws-sigv4` option, whose value follows the format `aws:amz:<region>:<service>`. Two parts must be right. The service name is `aws-external-anthropic`, and the region has to match the region in the endpoint URL. A mismatch in either produces a generic signature-rejection error and no specific diagnostic, so both need a manual check.

Her URL now uses the hostname `aws-external-anthropic.us-east-2.api.aws`, while the option still says `us-west-2`. The corrected value is:

```bash
--aws-sigv4 "aws:amz:us-east-2:aws-external-anthropic"
```

If the rejection persists with matching regions, the spelling of the service name is the next thing to inspect.